A phantom discrepancy shows up every month when matching payouts to the bank is mixed with matching orders to revenue. Avoiding it takes two separate reconciliations, fed by three separate pulls: gross orders by date, net payouts by settlement date, and the fees and refunds that make up the difference. In an illustrative case, USD 38,400 in orders less USD 1,490 in fees and refunds leaves USD 36,910 paid out. This is how the month-end-prep skill in Anthropic's Small Business plugin handles Shopify.